# How to invite people to a Claude chat by email

Inviting people by email is the default way to share a Claude chat, and it keeps the conversation private to the people you pick. If you want anyone holding the link to be able to view the chat, that is a different feature, called a public link.

**Before you start:** Use claude.ai on the web. Sharing with specific people works on every plan (Free, Pro, Max, Ultra, Team and Enterprise), but you can't yet start it from the mobile app. The people you invite can open the chat on any device.

**Steps**

1. Open the chat and click "Share" in the upper right corner. When that button isn't showing, click the arrow beside the chat's title and choose "Share session" or "Share chat."
2. Type one or more email addresses under People with access.
3. Click "Send."

**What happens next:** Every person you listed receives an email carrying your name, the chat title and a link. That link is tied to the address you entered, so forwarding the email to someone else gives them nothing they can open. To include another person, you add them yourself.

In the share dialog, an invite is marked Pending until its recipient opens it. You can remove a pending invite whenever you like, and one that stays unopened expires after 30 days. All invites look alike to you until they are opened, so you never learn from the dialog whether an address has a Claude account.

**Daily limit:** Claude caps how many people you can invite in a day. Reaching the cap brings up a message in the share dialog, and you can try again later.